**Q: A teammate keeps saying we need to "adopt" the compaction block. Is that an API call?**

It's just your next ordinary request, built differently. In the Claude API's on-demand compaction (beta `compact-2026-09-04`), the adopting request is the first one sent after the `compaction` summary block arrives. Remove from the front of the history exactly the messages that the compaction request carried, and put the block first. In Python:

```python
kept = history[len(compacted_messages):]
messages = [{"role": "assistant", "content": [compaction_block]}] + kept
```

Here `compacted_messages` is the `messages` list of the compaction request. Whatever was appended since then stays, including thinking blocks, and that thinking keeps verifying provided the model can read it, compaction ran on a model with preserved thinking, and `system` and `tools` are unchanged. Include the beta header.